**Screenshots in, marked-up screenshots out?**

Analysts using a digital forensics workbench collect long event logs along with screenshots of suspicious login pages. The product manager asks for a feature that reads all of it at once and hands back each screenshot with red circles drawn on it.

Claude Mythos 5, available to organizations verified by Anthropic, handles the reading side. It accepts text and images as input, and its context window, the amount that it can work with at once, is 1M tokens. Its output is text only, so it can describe what is suspicious in a screenshot but can't return an edited image. Any drawing has to happen in the workbench's own code. The written findings can run up to 128K tokens, which is the maximum output on the synchronous Messages API.